**What happens to workspace access after a promotion or demotion?**

*We're reshuffling roles in our Claude Platform organization: one admin becomes a developer, and one user moves to billing. Which workspaces will each of them be able to reach afterwards?*

The demoted admin loses access to all workspaces except those where a role was manually assigned to them. This rule covers any organization admin or billing member who drops to user or developer. If your former admin needs a workspace where no role was manually assigned, add them to it as you would any developer.

Your promoted user gains automatic access to all workspaces, as does anyone raised to an admin or billing role. No per-workspace step is needed in that direction.